The agent config carries four things in Claude Managed Agents: tools, skills, the model and the system prompt. It has two properties worth knowing. It is reusable, so the same definition can serve more than one session (a session is one run of the agent), and it is versioned. The sandbox is not described here; that belongs to the environment config, the second configuration a developer supplies to this hosted agent product.